Staff at a publishing house have been adding plugin catalogs they found online, and the administrator wants only the catalogs the company added to appear. She also worries about destroying people's setups if she changes her mind.

The boolean key `userPluginMarketplacesEnabled` in Claude Desktop on 3P, available since version 1.37937.0, lets users add plugin marketplaces. Set to `false`, it makes the app hide the marketplaces the organization did not add and normally not load their plugins. Turning it back on restores those marketplaces.

Off has side effects. It normally also stops plugins in skills folders, with their hooks and servers, and /plugin-authoring. The key applies only while the app runs in third-party mode, and it does not limit Claude Code in a terminal. Claude Code managed settings usually win over it without `parentSettingsBehavior: merge`, so marketplaces should be restricted there too.